**Why each number says where it came from**

Nobody can reproduce a metric next month if its origin was never recorded. For that reason, Anthropic's Small Business plugin has the rule "Every metric names its source." Its report-builder skill applies the rule through the one-line pattern for metrics in a report spec, `<name> = <formula> [source]`, where the brackets hold something like QuickBooks, HubSpot or an uploaded sales CSV.

```
Deals won         =  count of deals closed-won in period    [HubSpot]
```